Aiko maintains an email assistant for a recruiting agency. One button started running with no recipient filled in, so she began pasting hand-written checks for empty fields at the top of every script.

A single check before execution replaces them. In the Actions Specification (v2) of the email-agent demo (anthropics/claude-agent-sdk-demos repository), each action template declares a `parameterSchema`, a JSON schema for its parameters, such as one with `required: ["recipient"]`. All parameters are validated against that schema before the action executes:

```typescript
const validation = validateParams(params, template.config.parameterSchema);
if (!validation.valid) {
  return {
    success: false,
    message: `Invalid parameters: ${validation.errors.join(", ")}`
  };
}
```

When `validation.valid` is false, this TypeScript returns early with `success: false` and the validation errors joined by commas. Aiko lists `recipient` as required in the template's schema, and a click without it is stopped before the handler function runs.